# Repair in place, upgrade, or use another tunnel? Choosing for three MCP tunnel client errors

Some errors in the tunnel client's log of a Claude Enterprise MCP tunnel are fixed inside the install. Others need a newer release, a different tunnel, or Anthropic's involvement. Three messages span these outcomes.

**`invalid credential`** has to be traced to its cause before choosing:

| Cause | Outcome |
| --- | --- |
| Connect token from another tunnel | In place: replace the connect token |
| Tunnel ID doesn't match the tunnel's page in claude.ai | In place: correct the wrong tunnel domain or ID |
| Tunnel is archived | New tunnel, through the Helm or Docker Compose setup |
| Research preview tunnel for chart 2 or earlier, marked "This is a beta tunnel" | Upgrade from research preview |
| Plan or compliance configuration rules out tunnels | Contact your Anthropic account team |

**`is below minimum supported version`** always means an upgrade, and the question is which one. A research preview tunnel running a release earlier than 3.0.0 follows the upgrade from research preview. Such a tunnel's page shows a **Beta** badge or **Beta token**, or lacks a **Connect tokens** section. Every other install moves to the latest release.

**`exceeds limit 100`** reports that the routes have gone over the tunnel's route limit, and it leaves a real choice. A team with routes for retired MCP servers can remove them in place. A team that needs all its routes can move some to another tunnel. The third option is to ask the Anthropic account team about the route limit.